An in-house lawyer who is vetting tools for her department reads the short instructions of the `/gaps` skill and is puzzled. They run to four steps, with no detail on how owners get notified, how often reminders go out, or what the report looks like.

Those details are kept in another skill. In the Regulatory Counsel plugin (regulatory-legal) of Anthropic's claude-for-legal GitHub repository, `/gaps` is the open gaps tracker, and it tells Claude to load the gap-surfacer reference skill before doing substantive work. The reason is that gap-surfacer holds the detailed tracker schema, the status-report format, the owner-notification logic, the reminder cadence, the close and risk-accept modes, and the consequential-action gate. The notification logic is described as "per-send confirmation, no exceptions". Across the plugin, consequential actions such as filing, sending and executing are gated behind explicit confirmation.